Input that goes over a model's context window might be expected to trigger a 413 Request Too Large on the Claude API, but it does not. Code that handles oversized prompts by catching only 413 will miss this case. The API treats context window overflow as an invalid request: status 400, type `invalid_request_error`, message `prompt is too long`.